**I've heard that a team shouldn't expect to hit 100% of its stretch OKRs. Does Anthropic's metrics-review skill take that view too?**

It does. The metrics-review skill in Anthropic's product-management plugin tells teams to set OKRs (Objectives and Key Results) that are ambitious but achievable, and for stretch OKRs it names 70% completion as the target. The skill goes further and says OKRs should be uncomfortable. Its test is confidence: "If you are confident you will hit all of them, they are not ambitious enough." Note that the 70% figure is stated for stretch OKRs specifically. A team that feels sure of clearing every OKR on its list should, by this guidance, raise its goals while keeping them within reach.